Filling in a config file for a library's book-recommendation kiosk, a developer pauses at the `model` value. The kiosk calls Claude Platform on AWS, Anthropic's own service delivered through AWS infrastructure, and she remembers from an Amazon Bedrock project that Claude model names on AWS began with `anthropic.`.

That prefix is specific to Bedrock. Claude Platform on AWS takes the same bare strings as the first-party Claude API, with no provider prefix: `claude-sonnet-5-6` or `claude-opus-5-6`, for example. In Python:

```python
from anthropic import AnthropicAWS

client = AnthropicAWS()
client.messages.create(
    model="claude-sonnet-5-6",
    max_tokens=1024,
    messages=[{"role": "user", "content": "Suggest a mystery novel set at sea."}],
)
```

Called with no arguments, `AnthropicAWS()` needs `AWS_REGION` and `ANTHROPIC_AWS_WORKSPACE_ID` in the environment. If the kiosk borrows settings from the older Bedrock project, the `anthropic.`-prefixed IDs are the values to replace with bare ones.